Sofia is adapting an email assistant for a clinic-scheduling vendor's support desk. The agents there say that every confirmation carries the same weight, whether they escalated an outage or a typo. She wants serious escalations marked as more important.

In the email-agent demo from `anthropics/claude-agent-sdk-demos`, a one-click action's TypeScript handler can tell the user what happened through `context.notify`. The `forward_bugs_to_engineering` example in the Actions Specification (v2) derives the notification's priority from the bug's `priority` parameter:

```typescript
context.notify(`Bug report forwarded to engineering team`, {
  type: "success",
  priority: priority.startsWith("P0") || priority.startsWith("P1") ? "high" : "normal"
});
```

Bugs marked "P0 - Critical" or "P1 - High" produce a "high" notification, while "P2 - Medium" and "P3 - Low" produce "normal". The type is "success" in both cases. If Sofia renames the severity levels, she must update these prefix checks too.